A developer who needs to prepare a development environment for Zoom Team Chat, collect the app's credentials and get the app set up can follow one document covering all three tasks. It ships with the Zoom plugin for Claude, which lives under `partner-built/zoom-plugin` in the GitHub repository `anthropics/knowledge-work-plugins`. Inside that plugin, the team-chat skill holds the document, titled Environment Setup, as `concepts/environment-setup.md`.